An IT help-desk bot crashes when the Claude API refuses its server-held conversation, and the developer would accept an ordinary full request in that case. The bot uses the SDK helper for message threads, the beta Messages API feature that lets later requests send only new messages. By default the helper passes two errors to the calling code: `thread_fingerprint_mismatch`, raised when a fixed field such as `model` changes, and `thread_unsupported_request`. The `continue_unthreaded` setting handles the second one. A helper created with it sends the refused turn, and every later turn, without the `thread` field.

```python
thread = client.beta.messages.thread(
    model="claude-opus-5-6",
    max_tokens=16000,
    unsupported_request_behavior="continue_unthreaded",
)
```

TypeScript spells the option `unsupportedRequestBehavior: "continue_unthreaded"`. The helper requires Python `anthropic` 2.2.0 or TypeScript `@anthropic-ai/sdk` 1.2.0 or later.